**Q: Once Claude has my document up in the PDF Viewer plugin, does it just stop there? I had the impression it's supposed to suggest something different depending on what kind of file I opened.**

Your impression is correct. The `/pdf-viewer:open` command, part of the PDF Viewer plugin in Anthropic's anthropics/knowledge-work-plugins repository, instructs Claude to offer next steps after displaying a PDF, and the offer depends on the document type. The command supplies wording for three types:

- **Contract or report:** "Want me to highlight key sections or add review notes?"
- **Form:** "This has fillable fields — shall I help you fill it?"
- **Academic paper:** "Shall I walk through and annotate the key findings?"

Each of these is phrased as a question to you, made after the document is displayed.